**Q: We're about to release our Linux app built on Zoom's Meeting SDK. My understanding is that I should recheck the SDK and API names first, because they may differ between versions. Is that correct?**

Yes. The Meeting SDK Linux preflight runbook in the Zoom plugin for Claude (in Anthropic's knowledge-work-plugins repository) warns that "SDK/API names can drift by version" and tells you to validate current names against the docs or raw docs before release. For official docs it lists https://developers.zoom.us/docs/meeting-sdk/linux/ and https://marketplacefront.zoom.us/sdk/meeting/linux/. The raw docs it names in the repo are `raw-docs/developers.zoom.us/docs/meeting-sdk/linux/` and `raw-docs/marketplacefront.zoom.us/sdk/meeting-sdk/linux/`.